The **Claude Code remote control** permission is one of two permissions that a user needs for Remote Control when an Enterprise organization manages access with custom roles. The other is the cloud sessions permission, and the user's roles must grant both. With either one missing, running `/remote-control` in Claude Code shows:

```
Remote Control is disabled by your organization's policy
```

An Owner can check the user's roles and add what is missing at **Organization settings > Roles** (claude.ai/admin-settings/roles).